**The cost of handing Claude a command line**

Lab staff at an astronomy department ask an agent to rename, compress and sort telescope image folders by running shell commands. The developer wants the baseline overhead before choosing between Claude Opus 4.8 and Claude Sonnet 4.6.

The Claude API's bash tool definition adds 325 input tokens on Claude 4.7 and later models and on Claude Mythos Preview, and 244 on Claude 4.6 and earlier models. The per-model tool use system prompt, which applies whenever any tool is present, is charged too. With `tool_choice` set to `auto`:

- Claude Opus 4.8: 325 + 290 = 615 tokens
- Claude Sonnet 4.6: 244 + 497 = 741 tokens

Those sums are only the fixed part. Command output on stdout and stderr, error messages and large file contents consume additional tokens, so listing a folder of many thousands of images raises the bill.